**Q: Every morning I open Claude Code Desktop and type the same "review yesterday's code" prompt. Can the app just do that by itself?**

Yes, with a scheduled task. In Claude Code Desktop, a scheduled task starts a new Claude session automatically at the time and frequency you choose, so you write the instructions once and stop typing them each day.

A daily code review is a typical use. Others include dependency audits, dependency update checks, and morning briefings that pull from your calendar and inbox.

Keep one condition in mind if you make it a local task, meaning one that runs on your own machine: it only fires while the Desktop app is open and your computer is awake.